`partial_json` and `input` are the two places where tool input appears when the Anthropic Ruby SDK streams a Claude API response that contains tool calls. Tool input means the arguments of a tool call. While the stream runs, every `Anthropic::Streaming::InputJsonEvent` carries one fragment of that input in `partial_json`. After the stream ends, the `:tool_use` blocks in `stream.accumulated_message.content` hold it already parsed, in `input`. The example assumes a new stream created with `tools:`.

```ruby
stream.each do |event|
  print(event.partial_json) if event.is_a?(Anthropic::Streaming::InputJsonEvent)
end

stream.accumulated_message.content.each do |block|
  puts block.input if block.type == :tool_use
end
```